Argo CD and `kubectl apply` installs of an old beta MCP tunnel in Claude Enterprise are stopped without `helm uninstall`. Argo CD users turn off automated sync first. Both then scale down and wait, shown here with the default name `mcp-tunnel`:

```bash
kubectl -n mcp-tunnel scale deployment/mcp-tunnel --replicas=0
kubectl -n mcp-tunnel wait --for=delete pod --timeout=330s \
  -l app.kubernetes.io/instance=mcp-tunnel,app.kubernetes.io/component=gateway
```

When the pods are gone, Argo CD users delete the install's Application. With `kubectl apply`, the resources in the install's manifests are deleted from the cluster.